**Q: My workspace's default inference geography says `global` and I can't edit it. Am I missing a permission? I'd like to pick the region myself.**

Permissions aren't the cause. In Claude Models on Google Cloud (Anthropic managed), the Claude API operated by Anthropic and billed through Google Cloud, every workspace has `global` as its default inference geography, and that setting is read-only. Switching to another workspace won't help, because they all share the same value.

If you need to select a region for inference with Claude Desktop on 3P (Claude Desktop set up for third-party inference), use Google Cloud's Agent Platform instead. That service, formerly called Vertex AI, is managed by Google and has its own deployment path for Claude Desktop.